Mei runs the backend for a property management company's help desk. Her server has an endpoint that receives event notifications from Zoom Phone, and she wants a way to check that each incoming request carries a valid signature.

These notifications are webhooks, and the check is webhook signature verification. For it, the Zoom Phone reference in the Zoom plugin for Claude recommends setting one of two environment variables: `ZOOM_WEBHOOK_SECRET` or `WEBHOOK_SECRET_TOKEN`. The reference gives the two names as alternatives for the same purpose, and marks the setting as recommended rather than required.

To get the value, Mei follows this path: Zoom Marketplace -> Features -> Event Subscriptions -> Secret Token. She copies the Secret Token into her `.env` file under the name she has chosen:

```
ZOOM_WEBHOOK_SECRET=
```

Her verification code then reads the token from that variable when it checks signatures.